An event-planning assistant moves from a venue research phase to a booking phase, which needs a different system prompt and tool list. The developer wants to make that swap without invalidating any of the model's earlier thinking.

On-demand compaction on the Claude API (beta `compact-2026-09-04`) gives a clean order of operations. Thinking in turns kept after a `compaction` block verifies only while `system` and `tools` match the compaction request, so the approach is to keep no turns:

1. Send `"compaction": {"type": "summarize"}` over the whole conversation, under the existing `system` and `tools`.
2. On the next request, put the returned block first, followed by the new `user` turn, and send the new `system` and `tools`.

The block is accepted with any later `system` or `tools`, and with no kept turns there is no replayed thinking for the change to invalidate.